**Handoff message: Azure setup for linking our subscription to Anthropic**

Hi Tomasz and Lena,

I'm linking the Azure subscription that our engineers use for internal coding help to our Anthropic organization. I'm doing my part in Anthropic's Verification Portal, but the setup that lets Anthropic verify the subscription has to run in Azure, and I don't hold the roles for it.

The portal shows two commands, and they need two different kinds of access:

1. **Tomasz, the first command is yours.** It has to be run by someone with a Microsoft Entra role such as Cloud Application Administrator.
2. **Lena, the second is yours.** A subscription owner runs it.

I'm sending the commands together with our directory (tenant) ID, which has to accompany them for Azure. Please run them unchanged.

You'll want to know what this grants. Anthropic gets the Reader role on the subscription. That role can view the subscription's resources and settings, and some data too, logs being one example.

Lena, can you confirm one prerequisite first? A Claude model must already be deployed in Microsoft Foundry in this subscription before it can be linked. I believe we deployed one there, but I haven't checked.

Tell me when both commands have finished. I'll then click **I've granted access** in the portal. The portal saves the linking attempt from that click onward, but only in the browser where I'm working, so I'll finish the link from the same browser on my laptop.

Thanks,
Marek